**Q: Our general counsel assumes Anthropic's Legal plugin for Claude Cowork took a lot of custom software development. Did the lawyers have to write code?**

They did not. Anthropic's guide "How teams at Anthropic use Claude Cowork" says the legal team built the Legal plugin in an afternoon, without coding anything. The team pointed Claude at its actual work product: the memos, the risk frameworks and the policy documents.

The plugin itself consists of markdown files, which are plain text with light formatting. Those files tell Claude how Anthropic's legal team thinks about risk, how it reviews launches and how it structures advice.